The router is the entry point of a routing workflow, a pattern for Claude API applications that handle several types of request. User input reaches the router before anything else. The router makes an initial Claude call to categorize the request and then, based on the category, the input is forwarded to one specific processing pipeline.